**`order_by=time` in Get Cost By Dimension**

`order_by=time` sorts rows of the Claude API's beta cost endpoint, `GET /v1/organizations/analytics/cost`, by time bucket. The buckets follow the `order` direction, so the newest comes first by default. Inside each bucket, rows run by `amount` from highest to lowest. The setting depends on `time_bucket_width`, the parameter that divides the range into buckets; if that is absent, `time` is treated the same as `amount`. The endpoint is not available to organizations with HIPAA readiness enabled.

```http
GET /v1/organizations/analytics/cost?starting_at=2026-09-01T00:00:00Z&ending_at=2026-09-08T00:00:00Z&time_bucket_width=1d&group_by[]=model&order_by=time
anthropic-beta: analytics-usage-cost-2026-08-24
```